Blocks of type `redacted_thinking`, which the Claude API can return when part of the reasoning is redacted for safety, arrive whole in `content_block_start` and contain encrypted data without a text field. With the `thinking-token-count-2026-05-13` beta header, `thinking_delta` events carrying `estimated_tokens` can still follow inside such a block. Code that builds content blocks from the stream by hand has to allow for these events, even though the block offers no text field for them.